**Zero dropped blocks in my compaction test. Done?**

Only if there was thinking to drop. A test of kept thinking after Claude API compaction (beta) needs at least one kept turn containing a thinking block, so count them on the response you keep. In this Python SDK snippet, `second` is the response in the turn left out of the compaction request, and `third` is the first response after the swap:

```python
thinking_blocks = sum(block.type == "thinking" for block in second.content)
print(f"Thinking blocks in the kept turn: {thinking_blocks}")
print(f"Dropped thinking blocks: {len(third.input_transformations or [])}")
```

A passing run on Claude Fable 5.1, with `prefix_mismatch_behavior` set to `"error"`, prints:

```text
Thinking blocks in the kept turn: 1
Dropped thinking blocks: 0
```

If the first number is 0, the run hasn't tested anything.